**Q: My spreadsheet has the address column first and a bunch of extra columns left over from the TRES export. I'm guessing the contacts import doesn't mind the order or the extras?**

Your guess is correct. The tres-import-contacts skill in the TRES Finance plugin for Claude Code finds columns by header name, matched case-insensitively, so their order is irrelevant. Additional columns, such as the "Address details" enrichment columns that the export skill adds, are ignored. It looks for three headers. Contact Name is the label to assign to the address and is required for a row to be imported. Contact Address is the blockchain address and is also required. Contact Tag is optional, and several tags can share one cell when separated by commas, as in `Exchange, Custodian`.